**Choosing between a cloud environment and a self-hosted one for Claude Managed Agents on Claude Platform on AWS. My agent depends on a memory store. Does that decide it?**

It does. Pick the cloud environment, because sessions there attach memory stores as usual. A session that runs on a self-hosted environment on Claude Platform on AWS cannot attach a memory store at all. The failure comes early, since a session that includes one is rejected when you try to create it.

The restriction is specific to Claude Platform on AWS. With first-party Claude Managed Agents, both environment types, cloud and self-hosted, let sessions attach memory stores, so the combination of self-hosting and memory stores exists only there.